A Claude API access token from an `ant` CLI sign-in is short-lived, so it may be expired or close to expiring by the time a cURL request needs it. That case is covered by `ant auth print-credentials`, which renews such a token first on every run. Should renewal fail, the command shows a warning, and the fix is to run `ant auth login` once more.